Knowing what comes next makes a raw HTTP stream parser for the Claude API easier to write. For a simple text response, message metadata arrives first, then a text block opens, fills with text and closes, then message-level updates come, and finally the message is marked complete. In Server-Sent Events terms the sequence is:

1. `message_start`
2. `content_block_start`
3. `content_block_delta`
4. `content_block_stop`
5. `message_delta`
6. `message_stop`

The stop reason and usage are therefore seen after the text block has ended but before `message_stop`.